The dcf-model skill, titled DCF Model Builder and shipped in the model-builder agent plugin of Anthropic's anthropics/financial-services GitHub repository, tells Claude to discount projected cash flows with the mid-year convention. Under that convention each year's cash flow is assumed to occur in the middle of the year, so the discount periods run 0.5, 1.5, 2.5, 3.5, 4.5 and onward. The skill then computes each year's discount factor from the weighted average cost of capital (WACC):

```
Discount Factor = 1 / (1 + WACC)^Period
```